After a reorganization at a game studio, Marcus has moved from one team to another, and his standing in the studio's Anthropic organization should change with his job. Delphine, the engineer who automates staff changes, needs a call that alters his role while leaving him a member.

The Update User endpoint of Anthropic's organization API does this: it updates a member's organization role. Delphine calls it with the `POST` method and puts Marcus's user ID in the path:

```
POST /v1/organizations/users/{user_id}
```

The same path with `GET` is Get User, which retrieves the member, and with `DELETE` it is Remove User, which removes the member from the organization. Neither of those changes a role. For Marcus's move, her script therefore sends `POST` to `/v1/organizations/users/{user_id}` with his ID filled in.